For a monthly operations report, an engineer at a vending-machine operator queries Google Cloud's logs to list every settings change made to the internal route-planning assistant. The storage and key changes that she made herself are missing from the results.

The query is fine. On Claude Models on Google Cloud (Anthropic managed), Cloud Audit Logs doesn't record certain changes made on the Claude Console's Data retention page, where the Enterprise Frontier Safeguards (EFS) beta is configured. The unrecorded changes are those to:

- storage destinations
- the policy for new workspaces
- a workspace's storage
- a workspace's key
- a workspace's Anthropic Human Review setting

A report built only from Cloud Audit Logs will omit these, so she needs to note such changes herself as they are made.